When a developer wants people to add several Claude components in one step, such as a skill for filing expenses together with the MCP connector whose tools that skill calls, the thing to build is a plugin. It takes the form of a folder, and it can hold any mix of skills, MCP connectors, commands, and agents. Having a remote MCP server is not a precondition: a developer with nothing but a skill to share can still package it as a Claude plugin.